**Order of calls when writing a first Managed Agents program in Go**

*I want to sketch the call order before I write anything. Claude Managed Agents, Go SDK: what comes first, the session or the agent?*

The agent comes first. A session runs an agent that already exists, so a Go program starts with `client.Beta.Agents.New()`. The returned object has an `ID`, and the `Agent` field of `anthropic.BetaSessionNewParams` refers to it through a union type:

```go
Agent: anthropic.BetaSessionNewParamsAgentUnion{
    OfString: anthropic.String(agent.ID),
},
```

Those params go to `client.Beta.Sessions.New`. Keep in mind that agents are persistent. You create the agent once, save its ID, and pass that ID to every later session. In production the creation step belongs in setup and stays out of the request path.